**I ran `claude update`, so I must be on the newest Claude Code. Why do I still get `"thinking.type.enabled" is not supported for this model`?**

Check which release channel you're on. On Claude Code's stable channel, an update takes you only as far as the newest stable release, and that release can still be older than the minimum your selected model needs. Opus 5.5, for example, requires v2.1.280 or later, and Sonnet 5.5 requires v2.1.284 or later. Below that minimum, the CLI keeps sending a thinking configuration the model rejects.

Switch to the latest channel first, then run `claude update` again and restart Claude Code. If you can't upgrade far enough, run `/model` and choose Opus 4.6 or Sonnet 4.6.